Mutuality, term length, survival period, carveouts, governing law, restrictive covenants and fee-shifting are typical subjects of a playbook for non-disclosure agreements. A team records its position on such terms in `~/.claude/plugins/config/claude-for-legal/commercial-legal/CLAUDE.md`, and Claude confirms each one there before clearing an NDA as GREEN, meaning route to signature. The list of seven appears as a set of examples in nda-review, the NDA triage skill within the commercial-legal plugin of Anthropic's claude-for-legal repository.